Analysis of complex manufacturing systems that would have required years of effort from many people, and might not have been possible at all, is what Claude now enables at one shingle maker, by its CEO's account. He links this to how the firm holds its ground against much larger rivals, crediting 25 or 30 years of automation and data use. The speaker is David Humphreys, who leads TAMKO Building Products.